Who interviews for what is settled by a panel assignment, one of four deliverables in a complete interview kit. The remaining three are a question bank by competency, a scoring rubric and a debrief template. Claude is instructed to output this kit when it uses interview-prep, a skill in the human-resources plugin of anthropics/knowledge-work-plugins.